**Q: Table and column meaning via Collibra in Claude: which tools?**

The relevant tools are `get_table_semantics` and `get_column_semantics`. Collibra's Claude marketplace listing states that its MCP server can "retrieve semantic context for tables and columns," where semantic context refers to what the data means. One tool name refers to tables and the other to columns. The MCP server is the component that connects AI assistants to an organization's enterprise data intelligence platform, and the listing places this capability alongside natural-language search, upstream and downstream technical lineage, and the management of data classifications.